**Events in hookify rules**

Hookify is a plugin in Anthropic's claude-plugins-official repository that turns unwanted behaviors into hook rules. A rule is a small markdown file whose YAML frontmatter names an event and a pattern, followed by the message to show when the rule triggers. The `event` field decides which activity the rule watches, and it accepts five values.

A rule with `event: bash` is matched against Bash tool commands. The `file` event covers three editing tools: Edit, Write and MultiEdit. The `prompt` event applies when the user submits a prompt, and `all` matches every event. The remaining value, `stop`, matches when the agent wants to stop, which makes it the event for completion checks. For `stop` rules, the plugin's `/hookify` command file suggests looking for missing steps by checking the transcript or the completion criteria.

File rules can target either the code involved or the path of the file. The `/hookify` command file gives one suggested pattern for each purpose:

```
console\.log\(|eval\(|innerHTML\s*=
\.env$|\.git/|node_modules/
```

The first line matches code patterns: calls to `console.log(` or `eval(`, and assignments to `innerHTML`. The second line matches file paths that end in `.env` or contain `.git/` or `node_modules/`.

Patterns follow Python regex syntax. They are written as raw strings, so there is no need to escape them in YAML, and a sequence such as `\.env$` goes into the frontmatter exactly as it appears above.